**Every pod in Kubernetes comes with a default token. How do I make sure Anthropic refuses those and accepts only the token I project for the Claude API?**

Use an audience, and set it in two places with an identical value. Workload Identity Federation (WIF) trades a pod's JWT for an Anthropic access token, and a rule that requires `audience` causes Anthropic to reject default-audience tokens.

First, set it in the pod's projected volume:

```yaml
sources:
  - serviceAccountToken:
      audience: https://api.anthropic.com
      expirationSeconds: 600
      path: token
```

Then require it in the federation rule:

```json
"match": {
  "subject_prefix": "system:serviceaccount:inference:inference-worker",
  "audience": "https://api.anthropic.com"
}
```

Setting it only on the pod isn't enough. A rule with no `audience` matcher still matches default-audience tokens, which every pod already has projected.